**Q: Quick one: when did memory for Managed Agents reach the Go SDK, and what's the `agent-memory` header?**

The Anthropic Go SDK (anthropic-sdk-go) added the Memory public beta for Claude Managed Agents (abbreviated CMA) in version 1.38.0, released 2026-04-23. The header you mean is `agent-memory-2026-07-22`, a beta header that the SDK added in version 1.56.0, released 2026-07-02. The date in the header name is later than the release date of the version that added it, so copy the name exactly as `agent-memory-2026-07-22` and don't substitute July 2. Both additions were beta when they shipped.